Noor maintains four small web services and wants a vulnerability scanner available in every one of them without repeating the setup per project. She works mostly in a terminal.

The Claude Security plugin for Claude Code installs from the official Anthropic marketplace. Noor runs `claude` in her terminal, then pastes this at the Claude Code prompt:

```text
/plugin install claude-security@claude-plugins-official
```

A panel opens, and she selects **Install for you (user scope)**, which makes the plugin available in all her projects. When `Plugin is now active.` appears, she is ready to start Claude Code in any of the four repositories and run `/claude-security` to open the menu of scan and patch jobs.

Her coworker who avoids the terminal has other routes: the plugin can also be installed in the VS Code extension or the desktop app.